A developer at an online language school shows a small microphone icon next to each learner. Learners mute and unmute throughout a lesson, and the icons keep showing the state from the moment they arrived. She needs a signal telling her when to refresh them.

In the Zoom Video SDK for Web, that signal is the `user-updated` event, which reports participant state updates such as mute or video changes. The Video SDK Web reference in the partner-built Zoom plugin (anthropics/knowledge-work-plugins) has the handler re-check participant states by asking the client for the list of users again:

```javascript
client.on('user-updated', (payload) => {
  // Re-check participant states
  const users = client.getAllUser();
});
```

Each entry returned by `client.getAllUser()` includes `muted` and `bVideoOn`, booleans for whether audio is muted and whether video is enabled, so her icons can be redrawn from those values.